Filing, sending something to a client, making a representation and advising on strategy are four example moments at which a law school clinic student must stop and obtain the supervising attorney's sign-off. A supervisor is prompted to decide on these stopping points while authoring a guide for a practice area. The examples appear in the guide checklist of the build-guide skill in Anthropic's legal-clinic plugin.